**Q: What kinds of questions make Claude Opus 5.5 use `zoom` with the computer use toolset? And after a close-up, are its clicks measured on the close-up?**

With `computer_toolset_20260801`, Claude Opus 5.5 calls `zoom`, the action that captures one region at full resolution, when you ask about something that isn't legible at the screenshot's default resolution. Typical cases are tab titles, button labels, status-bar text, line numbers and file names in a sidebar. If no zoom comes when you expect one, narrow the question to a particular region or element, for example "What is the title of the second tab?" in place of a question about the whole screen.

Clicks are never measured on the close-up. Coordinates sent after a zoom stay in the pixel space of the full screenshot.